Fatima runs IT for a robotics startup. Local Code tab sessions in Claude Desktop should use a dedicated proxy server, except for traffic to the in-house Git server at `git.example.com`.

She can express that in Claude Code's managed settings, deployed through MDM or as a file, for developers on Claude Desktop v1.44121.0 or later:

```json
{
  "env": {
    "HTTPS_PROXY": "http://proxy.example.com:8080",
    "HTTP_PROXY": "http://proxy.example.com:8080",
    "NO_PROXY": "localhost,127.0.0.1,::1,.local,git.example.com"
  }
}
```

The first two variables change the proxy address. `NO_PROXY` lets `git.example.com` bypass it and keeps the local entries so local requests skip the proxy as well. If a computer has no Claude Code managed settings yet, Fatima also sets `parentSettingsBehavior` to `"merge"` so Desktop's policy still applies. On Windows, creating the file costs developers WSL sessions until she allows them.